When work on a pull request halts and then resumes at a later push or comment, after usage credits are able to pay again, that matches how Claude Code's PR Steward handles its monthly limit and the organization's usage-credit limit. At either one it pauses. To confirm that a limit was the cause, look on the pull request for PR Steward's comment, which it posts on reaching a spend limit. Restoring the ability to pay isn't the trigger by itself, since resuming waits for that next push or comment.